**My usual Claude model is being retired. How do I work out which newer one should replace it?**

Test different Claude models and compare them side by side. Anthropic recommends running these comparisons with the kinds of prompts and conversations that matter the most to you. If you mainly use Claude to brainstorm story ideas, for example, give the same brainstorming prompt to each model you are considering and read the replies next to each other. If you mostly talk through complex topics, use one of those conversations as the test. Anthropic suggests beginning as soon as the deprecation is announced, so that you have picked the best alternative before the old model is retired.